Noisy revision loops in a Claude Managed Agents (beta) session can be caused by vague success criteria. An outcome, which states what "done" looks like, is scored by a grader that judges each criterion on its own. "Data looks good" gives that grader nothing definite to test, whereas "CSV has a numeric `price` column" does. The place to write such explicit criteria is the `rubric` field of the `user.define_outcome` event.